Elena, a platform administrator, is writing the script that screens her team's Claude Code prompts. It must reject some messages, explain why, name the session, and add a note for Claude, and she is unsure how to nest the fields in its JSON reply.

Her script is a `UserPromptSubmit` hook, which runs before Claude processes a prompt. In its output, `decision` and `reason` sit at the top level, while the other event fields go inside `hookSpecificOutput` together with `hookEventName`:

```json
{
  "decision": "block",
  "reason": "Explanation for decision",
  "hookSpecificOutput": {
    "hookEventName": "UserPromptSubmit",
    "additionalContext": "My additional context here",
    "sessionTitle": "My session title",
    "suppressOriginalPrompt": true
  }
}
```

Here `"block"` rejects the prompt and `reason` is shown to the user. `additionalContext` is text for Claude's context, `sessionTitle` sets the title, and `suppressOriginalPrompt` leaves the prompt text out of the block message. For prompts that should proceed, Elena omits `decision`.